# Applying Claude API cost levers in sequence

Cost work on the Claude API is measured in cost per completed task. A *lever* is any change that can lower that number. Free wins, such as prompt caching, input and output token hygiene, and batch processing, cut spend without lowering output quality. Tradeoffs, such as budgets, effort and model choice, exchange cost for intelligence.

The work starts with a profile of where the workload spends its money, because most levers will not fit any particular application. In Anthropic's cookbook worked example, most candidates dropped out. The tool schemas were too small to justify tool search, the loops were too short for context editing or compaction, and there was no numeric work to give to code execution. The levers that came closest on cost each lost a correct answer.

Levers that survive the profile are ranked by expected savings. That ranking settles which levers are included and where the eval budget goes. It does not set the sequence, which is fixed: free wins first, then effort and budgets, then model choice.

Each lever ships as its own diff, so a revert is clean and any effect can be traced to one change. Once a diff is applied, the eval covering that lever's class of traffic is re-run, and pass rate and cost per task are read together. The comparison point is the previous kept configuration, and the original baseline serves only for the first lever. A lever that lowers cost while giving back accuracy does not count as an optimization: it is reverted and the reason is recorded.

The configuration that wins on the eval is then shadow-run on live traffic before cutover, which roughly doubles production spend for as long as it runs. The eval keeps running after the cutover.